`get_weather_data` is an example tool for the Model Context Protocol (MCP), specification version 2026-07-28. Its `outputSchema` describes an object that requires `temperature`, `conditions` and `humidity`. A valid JSON-RPC response sets `resultType` to `"complete"`, gives the three values in `structuredContent`, and repeats them as serialized JSON in a text item.

```json
{
  "jsonrpc": "2.0",
  "id": 5,
  "result": {
    "resultType": "complete",
    "content": [
      {
        "type": "text",
        "text": "{\"temperature\": 22.5, \"conditions\": \"Partly cloudy\", \"humidity\": 65}"
      }
    ],
    "structuredContent": {
      "temperature": 22.5,
      "conditions": "Partly cloudy",
      "humidity": 65
    }
  }
}
```